Viktor's Rust code fails to compile because a type name does not exist. He maintains internal tools for a construction company and is writing a job that removes finished building sites' Slack channels from Claude Tag. He typed `BetaDeletedClaudeTagSlackChannel` from habit.

The correct name puts the words in another order. In the Anthropic Rust SDK, the beta resource `client.beta().organization().claude_tag().slack_channels()` manages Claude Tag Slack channels, and its `delete(SlackChannelDeleteParams)` method returns `BetaClaudeTagDeletedSlackChannel`. The call sends `DELETE /v1/organizations/claude_tag/slack_channels/{id}`.

To find which entries to remove, Viktor first calls `list(SlackChannelListParams)` on the same resource. It sends `GET /v1/organizations/claude_tag/slack_channels`, and awaiting it returns `Page<BetaClaudeTagSlackChannel>`. He then calls `delete` for each finished site's channel.